**When an expected `review` arrives as `failed`**

An automatic control with a value looser than recommended would normally carry `status` `review` in Claude Compliance API Security posture results. It can instead come back as `failed`, rated `failed`, with a `null` `attestation`, while the Security posture page displays Passed. One cause is an attestation in effect that the API withholds on automatic controls; on a passing check, the same attestation leaves the check's `status` unchanged. That value is Completed, which the response shows only on manual controls, where it gives `attested_completed` and a `passed` rating while in effect.